Euromonitor Passport, a connector for Claude from the Claude marketplace, handles quantitative questions asked in natural language. Through it, a user can retrieve data points, statistics, historical series, and forward-looking figures from Euromonitor International's market intelligence. The reach of these questions is limited to the industries and geographies included in the user's Passport subscription.